**Question from a security engineer:** I want blocked users to know why and whom to contact. Where does that wording come from?

**Answer:** From two places. When your AI security server denies a claude.ai upload through a file check (beta, Claude Enterprise), the member usually sees the `deny_reason` that your server returned, then your organization's custom blocked prompt message. The specific cause fits in the first, and the contact details in the second. Don't count on everyone seeing them: some screens and older versions of the apps can show a general error, or no text. The refused file isn't sent, and the member might have to remove it before the text they typed can be sent.